sec-default, the security mod that Claude Code ships for organizations, protects mods that managed settings list. Where a mod is listed there, a person's mod, meaning one the person installed, is refused a write in that listed mod's folder. sec-default also guards the organization's configuration from file edits: a mod's file changes to an organization's saved settings are refused.